A coding agent can be given deep knowledge of the Fastly edge cloud platform through a set of six specialized skills that Fastly itself made. These skills are collected in one plugin, which appears in the Claude plugin marketplace with the short description "Fastly development tools and platform skills". That plugin is called the Fastly Agent Toolkit.